An animation studio's pipeline engineer is assembling one Messages API request in which Claude both edits render-job files and runs shell commands. He pasted the file-editing definition from an old chat thread without checking its date.

The definition belongs to the text editor tool, which comes in dated versions. When it is combined with other Claude tools, such as the bash tool, the tool version must match the Claude model being called. The history shows why: `text_editor_20241022` launched with Claude Sonnet 3.5, `text_editor_20250124` was optimized for Claude Sonnet 3.7, and `text_editor_20250429` was released for Claude 4.

With `claude-opus-5-6`, this entry works in `tools`:

```python
{
    "type": "text_editor_20250728",
    "name": "str_replace_based_edit_tool",
}
```

Anthropic's Tool reference lists model support. He should also count the additional tokens of every tool that the request includes.